Sharing one `headersHelper` script across several Model Context Protocol (MCP) servers was the goal of an addition in Claude Code 2.1.85, dated March 26, 2026. Such a script needs to tell the servers apart, and that release gave it two environment variables for the job: `CLAUDE_CODE_MCP_SERVER_NAME` for the server's name and `CLAUDE_CODE_MCP_SERVER_URL` for its URL.